**What do requests to the LeanData MCP look like? Plain English?**

Yes, the examples are plain English. The Claude marketplace listing for the LeanData MCP, the plugin connecting Claude to LeanData Orchestration and Scheduling, gives six natural-language prompts:

- "Take Jordan out of rotation while she's on PTO next week."
- "Why did the jane.doe@acme.com lead go to Alex?"
- "Copy West SMB as West Mid-Market and turn on weighting."
- "Remove Sam from every round robin pool he's in."
- "List users with a broken calendar connection."
- "Give me my booking link for the 30-minute intro meeting."

They span rotation changes, routing explanations, pool setup, pool membership, calendar troubleshooting and booking links.